A freelancer is quoting a small Windows Forms video-calling tool for a language school and wants to know how much of an existing sample he can keep as it is.

The Zoom plugin's "UI Integration Guide for Zoom Video SDK Windows", in Anthropic's knowledge-work-plugins repository, reviews the sample ZoomVideoSDK.WinForms and credits six practices. It marshals work onto the UI thread with `InvokeRequired` plus `BeginInvoke` throughout. It limits video to 30fps, which prevents UI overload. It calls `.Image?.Dispose()` before assigning a new bitmap. It runs `LeaveSession` plus `Cleanup` in `OnFormClosing`. Its JWT token decoder handles URL-safe Base64 properly. All operations are wrapped in try/catch. The guide shows the marshaling pattern like this:

```csharp
if (InvokeRequired) {
    BeginInvoke(new Action(() => pictureBox.Image = e.Frame));
} else {
    pictureBox.Image = e.Frame;
}
```